**Q: I heard the Zoom plugin's cobrowse skill has troubleshooting help for things like agents failing to connect and for CORS headers. Does it?**

It does. The zoom-cobrowse-sdk skill in the partner-built Zoom plugin includes a Common Issues guide, `troubleshooting/common-issues.md`, with quick fixes for five frequent Zoom Cobrowse SDK problems: the SDK not loading, token generation failing, the agent being unable to connect, fields not being masked, and the session not reconnecting after a refresh.

A second guide, `troubleshooting/cors-csp.md`, deals with cross-origin and Content Security Policy (CSP) setup. It covers `Access-Control-Allow-Origin` headers, `Content-Security-Policy` headers, cross-origin iframe handling and same-origin iframe handling. On iframes, the skill says to inject the SDK snippet into cross-origin ones, while same-origin iframes need no extra setup.